# Exercises: reading a two-tool Messages API request

Study this Python SDK request, which gives `claude-opus-5-6` both web search and web fetch, the tool that retrieves the full content of a webpage or PDF.

```python
client = anthropic.Anthropic()

response = client.messages.create(
    model="claude-opus-5-6",
    max_tokens=4096,
    messages=[
        {
            "role": "user",
            "content": "Find recent articles about quantum computing and analyze the most relevant one in detail",
        }
    ],
    tools=[
        {"type": "web_search_20250305", "name": "web_search", "max_uses": 3},
        {
            "type": "web_fetch_20250910",
            "name": "web_fetch",
            "max_uses": 5,
            "citations": {"enabled": True},
        },
    ],
)
```

**Exercise 1.** Do the two tools share one usage limit?

*Answer.* They do not. `max_uses` is set per tool: 3 on web search and 5 on web fetch.

**Exercise 2.** Which tool definition switches citations on?

*Answer.* The web fetch definition does, through `"citations": {"enabled": True}`.

**Exercise 3.** Put Claude's actions for this prompt in order: write the analysis, fetch, search, select.

*Answer.* Search comes first and surfaces relevant articles. Claude then selects the most promising results, fetches their full content, and finally delivers a detailed, cited analysis.

**Exercise 4.** The user message changes to "read the README from the anthropics/anthropic-sdk-python repository." No URL is included. Must the application look up the address first?

*Answer.* No. With both tools enabled, Claude handles a specifically named page or document by finding it through web search and then fetching what the search returned. URLs from previous web search results are a permitted source for web fetch by default.